`root-cause-capa`, the skill that consumes nonconformance reports (NCRs) in the claude-for-manufacturing plugin of anthropics/claude-plugins-official, blocks whenever an NCR's `requirement_cited` field is null. The NCR contract separates two cases by the `requirement_not_locatable` flag. If the flag is true, the skill blocks with a pointer back to `ncr-writeup`, the skill that emits the NCR, because nonconformance is always against a requirement. If the flag is false, it blocks because the producer did not follow its own rule.